**Q: I'm new to Redshift and a bit lost. When I call the Data API, how do I tell it which database to talk to and how to log in?**

Each Amazon Redshift Data API action that connects to the database needs exactly one target, one auth method and the required `Database` field, as laid out in the redshift-api skill of Anthropic's claude-tag-plugins repository. The target depends on your deployment. For a provisioned cluster, set `ClusterIdentifier` and pair it with either `DbUser` or `SecretArn`. For Redshift Serverless, set `WorkgroupName`; auth there is IAM, and you can optionally add `SecretArn`. `Database` names the database you connect through. The connection fields for a provisioned cluster look like this:

```json
{"ClusterIdentifier": "my-cluster", "Database": "dev", "DbUser": "me"}
```